A machine that has an `ant auth login` profile, an `ANTHROPIC_AUTH_TOKEN` variable, or an `ANTHROPIC_API_KEY` variable already holds what a Java program needs to authenticate to the Claude API. No key has to appear in the code. The Anthropic Java SDK call that finds these environment credentials and builds a client from them is `AnthropicOkHttpClient.fromEnv()`:

```java
AnthropicClient client = AnthropicOkHttpClient.fromEnv();
```